A platform administrator hears that the team's agent keeps stopping for human sign-off. He wants to know which tools went straight through and which needed someone's approval, and so far he has been reading session histories one by one.

Managed Agents records this on OpenTelemetry tool spans. The attribute `anthropic.tool.evaluated_permission` holds the result of evaluating the permission policy for a tool use, and its value is either `allow` or `ask`. Grouping spans by `gen_ai.tool.name` and this attribute gives him the breakdown.

Only the tool spans that the Claude API emits in Managed Agents sessions have the attribute. Anthropic SDK spans and Messages API spans don't. Denied uses won't show up either: the API emits no tool span when the server denies the use under the `auto` permission policy, or when the application denies it in a `user.tool_confirmation` event.